**Pre-delete checklist for an EFS S3 storage destination?**

On Claude Platform, Enterprise Frontier Safeguards (EFS, in beta) asks for two things before you delete the storage destination (Anthropic's record of your Amazon S3 bucket):

1. **Empty prefixes.** Wait until `slab/` and `media/` hold nothing, checking both the top of the bucket and the same prefixes under `safeguards-data/`. Old versions and delete markers count as contents. Let the data expire first, because deleting early loses it without any warning.
2. **Working access.** Leave Anthropic's access in place until the delete finishes, since Anthropic looks in the bucket first.

The delete is available on Claude Platform only if Anthropic's records show that your organization uses Claude for internal tools alone, and it can't be undone.